On the train to work, a high school teacher named Amara uses Claude on her phone to draft a quiz and save it to Google Drive. She wants to be asked before Claude creates or shares anything, but she can't see where to set that on the small screen.

The control is **Permission mode**, a setting that affects whether Claude asks before it makes a change through the Google Drive connector. In Claude for iOS and Android, Amara finds it by selecting **+**. She then picks **Manual**, an option that can also be labeled **Manually approve**.

Not every message box has **Permission mode**, so the step applies only where the setting appears. Amara should make the choice before asking for the file, and also check the connector's **Tool permissions**, since a tool set to **Always allow** can run without asking.